**Reference: The 21 Tools of the Richpanel AI Connector**

Richpanel AI, listed in the Claude marketplace, is a connector for running a Richpanel helpdesk and AI support agent from Claude. A tool is a named operation that the connector makes available to Claude. The connector offers 21 of them, and they fall into two groups: ten that act on conversations and tags, and eleven that look up records or analytics.

| Acting on conversations and tags (10) | Lookup and analytics (11) |
|---|---|
| `add_private_note` | `get_available_metrics` |
| `add_tags_to_conversation` | `get_conversation` |
| `assign_conversation` | `get_customer_by_email_or_phone` |
| `create_draft` | `get_user` |
| `create_tag` | `list_ai_closure_candidates` |
| `remove_tags_from_conversation` | `list_conversations` |
| `send_message` | `list_tags` |
| `snooze_conversation` | `list_teams` |
| `update_conversation` | `list_users` |
| `update_conversation_status` | `query_analytics` |
| | `search_conversations_by_customer` |

The names follow a visible pattern. Every lookup or analytics tool begins with `get_`, `list_`, `query_` or `search_`: four start with `get_`, five with `list_`, and one each with `query_` and `search_`. The action tools begin with verbs such as `add_`, `assign_`, `create_`, `remove_`, `send_`, `snooze_` and `update_`.

Tags appear on both sides of the table. `create_tag`, `add_tags_to_conversation` and `remove_tags_from_conversation` sit among the action tools, while `list_tags` sits among the lookups. Analytics has two tools of its own, `get_available_metrics` and `query_analytics`.